An engineering manager has an afternoon to set up a new AI assistant and can't decide whether to spend it refining her instructions or linking it to her work apps. Daniel Jacobson, Director of Product Management for Developer Products at HubSpot, has a clear preference. In Anthropic's Q&A on Claude Cowork, Jacobson's second piece of advice was "connect everything," and specifically: "Wire up connectors before you spend time prompting." Connectors are the integrations that let Claude pull context from other tools. Jacobson argued that the leverage isn't the model but the model with access to your Slack, transcripts, Calendar, issue tracker and Gmail. As an illustration, Jacobson said a daily briefing that pulls live data is worth ten generic productivity tools.